**Copying plugin hooks to an SSH host: the Claude Desktop default**

Copying plugin hooks to the host in an SSH remote session is on by default for Claude Desktop deployments on Amazon Bedrock, Amazon Bedrock Mantle, Claude Platform on AWS, Claude Models on Google Cloud (Anthropic managed), Google Cloud's Agent Platform, Microsoft Foundry, or an LLM gateway. The default also covers a Claude apps gateway that serves Code sessions no `code` settings, for example because its policies use `cli`. Copying requires Claude Desktop 7.37095.0 or later, with macOS or Linux on both the device and the host.